Claude Code sessions at a fintech startup suddenly fail to authenticate against a vendor's API. Omar, the on-call engineer, cannot find the secret in the current setup and wants to learn whether someone removed it and what else changed around the same time.

He filters the Compliance API feed for deletions:

```
GET /v1/compliance/activities?activity_types[]=ccr_agent_proxy_credential_deleted
```

A `ccr_agent_proxy_credential_deleted` activity means a Claude Code agent proxy credential's secret material was removed and can no longer be sent to any host. The event carries `credential_id`, the deleted credential (for example "apc_01HX..."), and `profile_id`, the agent proxy profile it belonged to (for example "capp_01HX..."). The profile ID is included so the deletion can be correlated with the profile's other audit events after the credential row no longer exists. Omar uses it to gather that profile's events into one timeline.